**Q: MCP App server is written. How do I put it on HTTP with Express?**

In TypeScript, wrap the MCP handler with `toNodeHandler` and mount it on `/mcp` after three pieces of middleware. Here `createServer` is your function that builds an `McpServer`, registers the app's tool and resource, and returns it:

```typescript
import { originValidation } from "@modelcontextprotocol/express";
import { toNodeHandler } from "@modelcontextprotocol/node";
import { createMcpHandler } from "@modelcontextprotocol/server";
import cors from "cors";
import express from "express";

const expressApp = express();
expressApp.use(cors());
expressApp.use(originValidation(["localhost", "claude.ai"]));
expressApp.use(express.json());

const handler = toNodeHandler(createMcpHandler(createServer));
expressApp.all("/mcp", (req, res) => void handler(req, res, req.body));

expressApp.listen(3001, (err) => {
  if (err) {
    console.error("Error starting server:", err);
    process.exit(1);
  }
});
```

The server is then available at `http://localhost:3001/mcp`. `toNodeHandler` is imported from `@modelcontextprotocol/node`, and the route passes `req.body` as the handler's third argument.